**`/chat/users/{userId}/channels` in the Zoom Team Chat API**

`/chat/users/{userId}/channels` serves three operations in the Zoom Team Chat API. POST creates a channel and GET lists the user's channels. DELETE batch deletes channels, and the Zoom plugin's Team Chat reference in anthropics/knowledge-work-plugins files that operation under the Chat Channels (Account-level) tag, a separate endpoint group from the Chat Channels tag that holds the other two.

```
POST   /chat/users/{userId}/channels   createChannel
GET    /chat/users/{userId}/channels   getChannels
DELETE /chat/users/{userId}/channels   batchDeleteChannelsAccountLevel
```